Lena, a DevOps engineer, moved a meeting-transcription bot into a Docker container. It joins the Zoom call and the audio subscription reports success, yet no sound ever reaches her code. The Zoom plugin's Linux transcription bot guide describes this symptom for Zoom Meeting SDK bots in Docker: subscription succeeds but no audio callbacks arrive. Its fix is a config file at `~/.config/zoomus.conf` with a `[General]` section setting `system.audio.type=default`:

```bash
mkdir -p ~/.config
echo "[General]\nsystem.audio.type=default" > ~/.config/zoomus.conf
```

The guide also says to set up PulseAudio for audio access in Docker or headless environments. Its example setup script starts the daemon and creates a virtual speaker and microphone:

```bash
pulseaudio --start --exit-idle-time=-1
pactl load-module module-null-sink sink_name=virtual_speaker
pactl load-module module-null-sink sink_name=virtual_mic
```

Lena adds both steps to her container.